A Code tab session in Claude Desktop could get stuck when its working folder was missing. From v1.18286.0, released 2026-07-02, the user could pick another folder; the conversation forked into it and the app archived the stuck session. That option was labeled "Choose folder". For a session link that led to the "session not found" page, the same release offered a way to open it again under the correct organization, labeled "Switch organization".